PROVED, REFUTED and OPEN are the three marks a claim can carry in the ledger that tracks progress on a hard mathematics problem across rounds. New entries are added round by round, after the workers' answers have been read, and a running summary is rewritten at the same stage. The role responsible for the reading, the summary and the ledger additions is the judge of `siege`, a Claude Code skill in the math-proof plugin.